The Zoom Meeting SDK for Windows gets blocked if an app pushes raw frames from inside one of its callbacks, according to the Zoom plugin in anthropics/knowledge-work-plugins. The remedy is to move the send work to its own thread every time, for example by putting the line below in `onStartSend()`. The plugin's "Send Raw Data" guide files this rule under the heading "Threading is Required".

```cpp
std::thread([this]() { SendFrames(); }).detach();
```